For new-hire onboarding, a trainer at a logistics company wants a short animation showing how a parcel moves through the depot. She already has the wording, a small chart, some arrows and boxes, and a few photos, and she wants those materials to move on screen. Claude Motion, announced in beta on October 8, 2026 for Team and Enterprise plans, makes animated explainers of this kind. Anthropic's changelog says it animates a user's text, charts, shapes, and images by writing code, not by calling a video generation model. The trainer asks Claude for an animated explainer of the parcel's route using her text, chart, shapes and photos. What Claude produces is code that animates those elements, and no video generation model is called to make it.